**My understanding is that the workflows in Anthropic's productivity plugin aren't written for any one vendor's apps. Is that right?**

Yes. The CONNECTORS.md file of the productivity plugin in anthropics/knowledge-work-plugins calls plugins "tool-agnostic". By that it means workflows are described in terms of categories of tool, such as chat, project tracker or knowledge base, and not in terms of specific products. A step in the plugin refers to the kind of tool it needs, through a placeholder like `~~chat` or `~~knowledge base`, and the product behind that category is whichever one the user has connected.